**Adding or removing co-editors on a Zoom event**

Adding a co-editor to a Zoom event and removing one are done by the same operation, a PATCH whose operation ID is `coeditoractions`:

```
PATCH /zoom_events/events/{eventId}/coeditors
```

To see who the co-editors are, send GET to that identical path, which is the operation `getCoEditors`. These two calls form the Co Editors tag of the Zoom Events API in the endpoint inventory kept by the Zoom plugin in Anthropic's `knowledge-work-plugins` GitHub repository.